Token costs only, with 5-minute caching, per-request pricing by prompt length and no session runtime: on that basis Anthropic's coding benchmark on Claude Managed Agents (October 2026) found savings of 30% (95% interval 27% to 33%) and 32% (29% to 35%) against Claude Opus 5.5 alone at `medium`. The matching pass-rate losses were 3.3 points (0.8 to 5.8) and 4.2 points (1.3 to 7.1). Including the evaluation's extra tool-call check reduces the 32% to 27% (25% to 30%). The savings came from Claude Haiku 5.5 subagents, without and with a delegation prompt respectively.